**Do all Linked billing requests go through the beta namespace?**

No. Only Claude API requests that send `billing_policy` require the `user-profiles-billing-2026-10-01` beta header. Leave that field out and your organization pays, so Python code can name the customer's user profile on the ordinary `client.messages.create` method, without a `betas` list. Linked billing itself remains a beta feature, and this self-paid form is refused with `linked_billing_required` for organizations that Anthropic limits to billing customers.

```python
import anthropic

client = anthropic.Anthropic()

reply = client.messages.create(
    model="claude-opus-5-6",
    max_tokens=1024,
    messages=[{"role": "user", "content": "Summarize this ticket."}],
    user_profile_id="uprof_01HV9Z",
)

for block in reply.content:
    if block.type == "text":
        print(block.text)
```